**We want our Claude Code policy computed on each machine at launch instead of shipped as a fixed file. Is there a supported way to do that?**

Yes. Claude Code has a `policyHelper` settings key that runs an executable which computes managed settings at startup. Managed settings are the ones your organization deploys. Three sub-keys control the helper:

- `policyHelper.path` names the helper executable that Claude Code runs.
- `policyHelper.refreshIntervalMs` re-runs the helper in the background on an interval.
- `policyHelper.timeoutMs` sets how long Claude Code waits for the helper.

All four keys have managed scope. They have to be delivered in managed settings, so a developer's `~/.claude/settings.json` and a repository's `.claude/settings.json` or `.claude/settings.local.json` are not valid places for them.